**Removed plugins in the Claude Tag API**

A removed plugin can be restored to a Bundle through the Claude Tag API under two requirements: the organization has no restriction on changes, and the plugin still meets the conditions for adding plugins. Meeting those conditions might mean clearing its `not_available` settings or group settings, which can make it available to more members. Note the settings before clearing them, then restore them after the plugin is back in every Bundle. The API is a beta for Claude Enterprise organizations only.